**Who writes the transcript? Message history in five SDK tool runners**

The tool runner, a beta helper in Anthropic's SDKs, sends requests to the Messages API, runs the tools Claude calls and keeps the list of messages that forms the conversation. After a turn with tool calls, it normally adds the assistant message and the tool results to that list. This step is the automatic append. Whether your code can switch it off depends on the language.

In C#, Java and PHP, the switch is a method call. Calling a state setter inside the loop marks the state as modified, and the runner leaves out its automatic append for that turn. C# has two setters, `SetParams()` and `PushMessages()`. Java has `setNextParams()`. PHP has `setMessagesParams()` and `pushMessages()`. From that point, keeping the conversation valid is your job for that turn.

Ruby looks at where the call is made. Inside an `each_message` or `each_streaming` block, calling `feed_messages` takes over message history, and so does reassigning `runner.params[:messages]`. Between two `next_message` calls, `feed_messages` adds a follow-up and takes nothing over. The `next_message` method advances the runner by one turn, and the assistant message and tool result for that turn are in the history before the call returns.

Go has no such switch. Unlike the other SDKs, its runner appends the assistant message and tool results unconditionally. Edits to the public `runner.Params` field affect the next request, but they never suppress the append.

| SDK | What stops the automatic append |
|---|---|
| C# | `SetParams()` or `PushMessages()` in the loop |
| Java | `setNextParams()` in the loop |
| PHP | `setMessagesParams()` or `pushMessages()` in the loop |
| Ruby | `feed_messages` or reassigning `runner.params[:messages]` inside `each_message` or `each_streaming` |
| Go | Modifying `Params` does not stop it |